Ask Aya, the National Domestic Workers Alliance (NDWA) tool built on Claude, launched in March 2026. It had about 2,200 users at the time of Anthropic's case study, with a larger rollout planned. NDWA's goal is to reach 10% of the 2.2 million domestic workers with it. Workers bring concrete asks, such as how to request time off for a daughter's birthday, how to draft a raise request, or how to write a message to an employer in English when their first language is Spanish.